**Q: I've been matching mitochondrial genes on 'MT-' for human samples. The same prefix should carry over to my mouse data, right?**

No, the prefix is species-specific. According to the scverse QC guidelines in the single-cell-rna-qc skill of Anthropic's bio-research plugin, mouse mitochondrial genes start with lowercase 'mt-', as in mt-Nd1 and mt-Co1. Human mitochondrial genes start with uppercase 'MT-', as in MT-ND1 and MT-CO1. These prefixes identify the genes behind mitochondrial content, the single-cell RNA-seq quality control metric that gives the percentage of a cell's counts coming from mitochondrial genes. Use 'mt-' for the mouse samples and keep 'MT-' for the human ones.